Priya built a job runner that launches Claude Code with `--output-format stream-json` and parses the messages it emits. When Claude Code refuses to start, some failures leave only text on stderr, so her dashboard shows an empty job. Her workaround is a fragile pattern match against the error text.

The environment variable `CLAUDE_CODE_STARTUP_FAILURE_RESULTS` addresses this gap. With the value `1`, a session started with `--output-format stream-json` writes a result message naming why Claude Code refused to start, covering startup failures that would otherwise end with stderr alone. Her parser can then read the reason from the stream it already handles.

```bash
export CLAUDE_CODE_STARTUP_FAILURE_RESULTS=1
claude -p "Triage the failing build" --output-format stream-json
```

The machines that run her jobs need Claude Code v2.1.274 or later for the variable to work.